A medical writer spends days gathering and reading published papers before she can begin a single summary, and her manager asks whether that stage can be shortened. One medicines company quoted on Anthropic's Claude for Life Science Teams page reported doing this. It connected Claude to trusted resources such as PubMed through MCP, the connection method it named for linking Claude to those resources. In its words, "By connecting Claude to trusted resources like PubMed through MCP, we're accelerating literature reviews that once took days." The company said this frees its teams to focus on advancing the science and technology behind life-transforming medicines. It explained its urgency by saying that speed matters because patients are waiting for new medicines, and that it uses Claude to enhance productivity across the company.